Waiting is part of the repair that puts an MCP tunnel install in Claude Enterprise on a certificate authority (CA) that setup added. An Owner has confirmed that the install's fingerprint equals the added CA's, but a Helm rollout might still have an old pod, or a Docker Compose added host might still lack the new server certificate. Once neither is true, run the tool call test, which must pass before the old CA is revoked. A research preview tunnel needs release 3.0.0 or later.